**Once Anthropic marks a customer's EFS profile active, I can stop watching it, yes?**

Keep watching. For a platform offering Enterprise Frontier Safeguards (EFS) on Amazon Bedrock, keeping access working includes tracking the approval status of each end customer after onboarding. An end customer can lose approval, and then you need to turn EFS off for them. During onboarding, that status is `programs.efs.status` on the user profile, which should read `active`.

The other ongoing task concerns the eligibility list, Anthropic's list with an ID starting with `elst_` that you attest against when creating a profile. For each new end customer, use the newest list instead of one saved from an earlier onboarding.